**Q: I don't enjoy step-by-step tutorials. Is there a tiny Claude Agent SDK project I can just clone and start editing? Ideally TypeScript.**

Yes, use Hello World. It is a minimal TypeScript project for the Claude Agent SDK, intended for exactly your case: starting from repository code. You'll find it in the `hello-world` directory of the `claude-agent-sdk-demos` repository on GitHub:

```
https://github.com/anthropics/claude-agent-sdk-demos/tree/main/hello-world
```

Clone it and run it before trying one of the full demo applications in the same repository. If you later decide you want the setup steps spelled out, or you want Python, the Agent SDK quickstart covers both TypeScript and Python.